**Making one existing Java call to Claude asynchronous and cancelable**

You have a working synchronous request, which is how the Anthropic Java SDK's client behaves by default, and you want a future in place of the finished message. You may also want to give up on the request partway. A single extra step in the call chain provides the future, and that step is `async()`:

```java
CompletableFuture<Message> message = client.async().messages().create(params);
```

In this line, `client` is an `AnthropicClient` and `params` is a `MessageCreateParams`. If the application runs on Java 9 or later, canceling `message` aborts its HTTP request and puts an end to retries.